**Q: Python SDK, Claude Tag: which method edits an existing domain entry, and do I need a second call to confirm the result?**

Use `client.beta.organization.claude_tag.bundles.domains.update(...)`. The entry's ID, which starts with `apr_`, goes first as a positional argument, and `bundle_id`, `match`, and `action` are keyword arguments. No second call is needed, because the method returns the updated entry:

```python
client = anthropic.Anthropic()

entry = client.beta.organization.claude_tag.bundles.domains.update(
    "apr_01Tk7mWb4XcQ9dF2yLs8Vn3e",
    bundle_id="capp_011CZkZjLP1cWxj5EtMmdgbq",
    match={"ports": None, "methods": None, "path_patterns": None},
    action={"type": "block"},
)

print(entry.action.type)
```

This example switches an allow entry to block, and `entry.action.type` shows the action that the entry now has. The call needs an Enterprise Admin API key, and the Claude Tag API is a beta for Claude Enterprise organizations only.